A developer edits another file in `demo_repo/`, reruns the follow-up cell of the Claude Cookbook's scheduled repository reviewer notebook, and gets a warning that the link to the earlier review is broken. He suspects that session resumption in the Python Claude Agent SDK failed. The resume worked; the warning comes from the notebook's comparison.

The notebook pins its baseline to run 1 and checks the reply's `previous_review_id` against the first review's id, while the prompt asks for the id of the most recent review in the conversation. A repeated follow-up therefore reports `prior_review_id_echoed=False` and prints the `RESUME-LINK-BROKEN` marker.

For repeated cycles, he should use the companion script, `scheduled_review.py`. It saves a new baseline after every run, so a repeated follow-up there keeps its link intact.